**Code review: replacing prompt-only JSON with `messages.parse()` in the Python SDK**

*Change under review:* a lead-intake service asked Claude in the prompt to reply in JSON, then parsed whatever text came back.

*Reviewer's comment:* The bug report shows the usual failure. One response left out the email field, and the step that creates the lead record broke. More prompt wording is unlikely to be the answer, since invalid JSON, missing fields and inconsistent types that survive careful prompting are exactly the cases structured outputs exist for. Extracting data from text is one of their main uses, too. The JSON outputs feature makes Claude's response follow a schema, so please switch to it.

In Anthropic's Python SDK, the recommended route is to define a Pydantic model and hand it to `client.messages.parse()` as `output_format`:

```python
from anthropic import Anthropic
from pydantic import BaseModel


class ContactInfo(BaseModel):
    name: str
    email: str
    plan_interest: str
    demo_requested: bool


client = Anthropic()

response = client.messages.parse(
    model="claude-opus-5-6",
    max_tokens=1024,
    messages=[
        {
            "role": "user",
            "content": (
                "Extract the key information from this email: "
                "John Smith (john@example.com) is interested in our Enterprise plan "
                "and wants to schedule a demo for next Tuesday at 2pm."
            ),
        }
    ],
    output_format=ContactInfo,
)

print(response.parsed_output)
```

The SDK does four things here. It transforms the Pydantic model's schema, sends the result as `output_config.format`, validates the response, and puts the parsed model in `response.parsed_output`. Underneath, that is the same field a raw Messages API call would set with `type: "json_schema"`, so nobody has to build it manually, and the hand-written parsing code can be deleted.

Expected output with `claude-opus-5-6`:

```text
name='John Smith' email='john@example.com' plan_interest='Enterprise' demo_requested=True
```